A developmental biologist has spent weeks annotating which kind of cell each entry in her dataset is, and she wants the model to receive those annotations. In scvi-tools, the setup that takes cell type labels is the one for scANVI. The data preparation reference in the scvi-tools skill of Anthropic's Bio-Research plugin registers the data through the `SCANVI` class instead of `SCVI` and adds a `labels_key` argument, which names the column holding the cell type labels. The other two arguments match the batch-aware SCVI setup: `layer` names the layer with raw counts, and `batch_key` names the batch column.

```python
scvi.model.SCANVI.setup_anndata(
    adata,
    layer="counts",
    batch_key="batch",
    labels_key="cell_type"  # Column with cell type labels
)
```